Self-set spend limits on Claude Models on Google Cloud (Anthropic managed) cause requests to return the spend limit error once they are reached. The spend compared against the limit is calculated at list prices, before discounts. Enforcement isn't immediate: recent usage can need a few hours before it counts, which lets requests continue to succeed for a while beyond the limit. That additional usage is charged too.